`stop_details`, in the beta types of the Anthropic TypeScript SDK, became a union in version 1.25.0 (2026-12-22). A union type can take one of several shapes, so the value no longer always describes a refusal. Code has to check the type of `stop_details` before it reads a refusal's fields. That release also added `schema_enforcement_failed` to the beta `stop_details` types.